**Q: Our launcher's `sandbox-exec` profile lets Claude Code write to the temp folder. Couldn't a command mess with Claude Desktop's own files in there?**

It could. Claude Desktop on 3P and macOS's developer tools both use files in the user's temporary folder, and they do so outside your corporate launcher's sandbox. Add this deny rule to the `sandbox-exec` profile so that Claude's commands can't change those files:

```text
(deny file-write* (regex #"^/private/var/folders/[^/]+/[^/]+/T/(\.?com\.anthropic\.|android-setup\.|ccd-|claude-|dxt-|hlsp-|mcpb-|xcrun_db)"))
```

Order matters here. Put the rule after the rules in your profile that allow writes.